**How can an admin switch everyone from a Claude Code plugin to the company's own reviewed version without making them set it up again?**

The tool for this is `pluginRedirects`, a managed setting in Claude Code that shipped in the week of December 14–18, 2026. It moves people from a plugin to a vetted copy in a marketplace that the organization manages. Two things carry over in the move: the plugin's enabled state and its non-secret options. Anthropic listed `pluginRedirects` among the admin updates in its changelog post dated Dec 19, 2026.